**Q: Is there one dial in the Claude API that goes both ways, cheaper for routine traffic and more thorough for hard cases?**

Effort does that. It lives at `output_config.effort` and sets how much work goes into the whole response.

```json
{"output_config": {"effort": "low"}}
```

Turn it down to cut cost or latency: the entire response scales down, and thinking shrinks with it. Turn it up when you want Claude to think more often or more deeply, then steer thinking further from the prompt.

The `thinking` field is a separate control. Its job is to set whether Claude thinks in thinking blocks, so reach for effort when the question is how much work the response gets.